**Scheduled deployments, files, and leftover data after a restore**

Scheduled deployments that you paused for a self-hosted Claude Managed Agents restore are handed back to their creators: ask them to unpause the ones they still want. If you use the Files API, list the files whose contents are gone with this command:

```
cma-server files audit
```

What clients wrote after the backup is still held in the database whose name ends in `_upgraded`. Drop that database once you no longer need the data.